**Scratch-script metrics and the choice of winner**

A scratch-script metric is a number computed on the side during a `/claude-api hillclimb` run, outside the eval's recorded results. It must not decide which variant of a Claude-powered app wins while it exists only in that script. Once it changes the pick, the loop stops so the metric can be folded in: add it to the runner's grader so every row carries it, declare it under `metrics` in `_state.json`, re-grade the existing variants, and rebuild the report and status table. The recommendation follows those steps.